Long-lived static API keys have an alternative on the Claude API: short-lived OIDC tokens issued by an identity provider that the developer already runs. Kubernetes, Okta, SPIFFE, Microsoft Entra ID, GitHub Actions, Google Cloud, and AWS IAM are among the supported providers, and the list is not exhaustive. Token exchange and refresh are handled by the SDK, while issuers and federation rules are defined in the Claude Console. Anthropic launched this authentication method on May 4, 2026 as Workload Identity Federation.